Claude Code in GitLab CI/CD (currently in beta) takes a description of what is needed and proposes a complete merge request (MR) that contains both the changes and an explanation of them. It can also turn an issue into working code with a single command or mention. While doing this, Claude is project-aware: it follows the guidelines in the project's `CLAUDE.md` file and the code patterns that already exist in the repository.